**When an MCP client may list a skill's directory**

Listing what sits inside a folder of an Agent Skill, such as `skill://pdf-processing/templates`, uses the optional method `resources/directory/read`, and a client is forbidden from calling it unless the server has opted in. Under SEP-2640, the Model Context Protocol's Skills Extension (Final, created 2026-04-23), the opt-in is a boolean inside the server's `io.modelcontextprotocol/skills` declaration. Left out, it defaults to `false`. The setting is `directoryRead`, the only one the extension defines, and it must be `true`.